`MessageCreateParams.Builder.addTool(Class<T>)` in the Anthropic Java SDK takes a Java class that defines a tool and adds it to a Claude request. The method belongs to the builder of the beta `MessageCreateParams` class in `com.anthropic.models.beta.messages`. The request goes out through `client.beta().messages().create(...)`, and the reply is a `BetaMessage`. Here `GetWeather` is a tool class and `client` is an `AnthropicClient`.

```java
import com.anthropic.models.beta.messages.*;
import com.anthropic.models.messages.Model;

MessageCreateParams.Builder createParamsBuilder = MessageCreateParams.builder()
    .model(Model.CLAUDE_OPUS_5_6)
    .maxTokens(2048)
    .addTool(GetWeather.class)
    .addUserMessage("What's the temperature in New York?");

BetaMessage response = client.beta().messages().create(createParamsBuilder.build());
```